**When `claude mcp add --web` stops on a Team or Enterprise plan**

`claude mcp add --web` (Claude Code v2.1.332 or later on Team or Enterprise) stops when the address is neither a connector your organization added nor a verified listing, or when it reports `Claude Code couldn't check this address`. Look for the connector at claude.ai/customize/connectors. If you find it, connect it, then run `/reload-plugins` in an open session or start a new one. If it is missing, ask an Owner to add it in **Organization settings > Connectors** on claude.ai, or add it there yourself if you can, and run the command again.